**Who receives `server_timeout`**

`server_timeout` is returned as the `stop_reason` only to Claude Messages API requests that enable Resumable Messages, a beta feature that lets one turn span several requests. It reports that the API ended the request at or before its server timeout. The `content` of such a response holds only the complete blocks, so an application should treat the response as truncated rather than as a finished answer.